**Q: Norton plugin for Claude: it takes general security questions too, beyond checking scams, correct?**

Correct, according to Norton's listing in the Claude marketplace. Besides analyzing suspicious content, the Norton plugin answers everyday questions in four areas: security, privacy, identity protection, and device performance. You ask them within the Claude chat, and Norton says you get the answers "right where you're already chatting." A question about protecting your identity or about how well your laptop is running would fit those areas, even when no suspicious email, text or link is involved.